**Why focused tasks beat multi-objective prompts**

One clearly bounded task consistently yields better quality than a single prompt chasing several objectives. For that reason, dividing a big job into small, discrete pieces still pays off, even though modern models including Claude 4.x have much better context awareness. The benefit comes from focus on a narrow scope rather than from working around context limits. This is the argument Anthropic makes in "Best practices for prompt engineering for 2026," dated November 10, 2025.